**Why does Anthropic's keep-tail compaction example slice four messages when it keeps two turns? Looks like a bug to me.**

It's correct, because turns and messages are different units. In that Python loop for keep-tail compaction (a Claude API beta, header `compact-2026-09-04`, that summarizes older turns and retains recent ones verbatim), a turn means a `user` message together with the `assistant` reply to it. Two turns are therefore four messages:

```python
KEEP_TURNS = 2
split = -2 * KEEP_TURNS
older, recent = history[:split], history[split:]
```

`split` evaluates to `-4`, so the cut lands four messages from the end. The loop performs the split right after appending an `assistant` reply. As a result, `recent` begins with a `user` message, and `older` is what goes into the compaction request.